**Which Claude plugin lists `getNegotiationInsights`?**

Three Model Context Protocol tools, `getNegotiationInsights`, `getCustomPriceEstimate` and `searchCompaniesAndProducts`, are named together on one Claude marketplace page on claude.com. They make up the tool list of a plugin that offers software pricing insights from Vendr. A reader who meets any of these three tool names can trace it to the plugin called Vendr Software Pricing Tools.